The logs of an auction-listing app show an odd mix during a freeze of its appraisal agent. A price lookup that the backend returned to the agent went through, while a user's message and an approval click both failed.

A self-hosted Claude Managed Agents server treats these requests differently while an agent is paused. New sessions, messages and tool confirmations are refused with HTTP `400`, and `error.details.error_code` is `agent_paused`. Tool results, the output that a client sends back for a tool call, are still accepted. The exception is a request that combines tool results with an interrupt, which the server doesn't accept.

The developer therefore checks for `agent_paused` on messages and confirmations, and doesn't count on the pause to block the backend's tool results.